A platform engineer named Tomás wants the preview workflow in his fork to follow his team's region and stack name, and he wants to edit as few lines as possible.

His fork comes from Anthropic's archived riv2025-long-horizon-coding-agent-demo repository, whose LEARNINGS.md gives the changes for `deploy-preview.yml`. The fixed region `AWS_REGION: us-east-1` becomes a reference to a GitHub Actions repository variable:

```yaml
AWS_REGION: ${{ vars.AWS_REGION }}
```

He then adds a repository variable called `APP_CDK_STACK_NAME` and uses it in the CDK deploy step in place of `canopy-app-stack`, the name of the Canopy demo project's stack:

```yaml
--stack-name ${{ vars.APP_CDK_STACK_NAME }}
```

Tomás can leave the S3 bucket names, the CloudFront domain and the distribution ID alone. LEARNINGS.md found that the workflow already read those correctly from `${{ vars.* }}` repository variables.